**What can someone do with an MCP tunnel setup token in Claude Enterprise, and how long does it last?**

Whoever holds a setup token can add or revoke a certificate authority (CA) on the tunnel. The tunnel's proxy depends on a certificate from a CA that the tunnel trusts.

An Owner creates the token in claude.ai under **Setup tokens** by clicking **Create setup token** and entering a name. It expires after 1 day unless the Owner selects 7 days under **Expires in**. The token is displayed once, so it must be copied at creation and then sent through the organization's secrets manager.

Not every install needs one. If the engineer uses their own certificates, meaning their own CA or their own server certificate, the Owner skips this step.